# Giving an Agent Access to Outside Systems with MCP

An agent built with the Claude Agent SDK can act only as far as its tools extend. A research agent whose tool is web search can look things up on the internet and nothing more. An agent that works with files can read and change its own filesystem, but other systems stay out of its reach. Real-world agents often have to work with databases, APIs, file systems and other specialized services, so this is a serious limit.

The Model Context Protocol (MCP) addresses it. MCP is an open-source standard for AI-tool integrations, and it makes connecting an agent to an external system easy. An MCP server supplies a set of tools for one system, and an agent connected to that server can use them.

Two servers for software development show how much reach a single connection adds.

**The Git MCP server** brings 13 tools that are specific to Git. With them an agent can examine commit history, check file changes, create branches and even make commits in a local repository. The agent stops being a passive observer and becomes an active participant in the development workflow.

**The official GitHub MCP server** operates at the level of the GitHub platform and provides more than 100 tools. They cover managing issues and pull requests, monitoring CI/CD workflows and analyzing code security alerts, among other parts of GitHub's ecosystem. The server works with public repositories and with private ones.

In the Python SDK, servers such as these are attached through the `mcp_servers` parameter of `ClaudeAgentOptions`.